A regional director is opening a fourth retail store and wants its manager to have the same dashboard the other stores use, with a way to narrow the view. Rebuilding it by hand seems like a waste of an afternoon.

In CorralData, boards are among the objects that the Claude connector can read and write. Its marketplace listing includes five board tools, `list_boards`, `get_board`, `create_board`, `update_board` and `duplicate_board`, along with three tools for board filters, `list_board_filters`, `get_board_filter` and `create_board_filter`. For the director's task, the names that fit are `duplicate_board` for copying an existing store's board, `update_board` for adjusting the copy, and `create_board_filter` for adding a filter. He makes the request to Claude in natural language via AskCorral and stays in the conversation while doing it.